# Decision guide: credential types for a Claude Tag custom connector

A custom connector lets Claude Tag reach a service with an HTTP API that isn't in the **Add a connector** list. Its **Credential type** field must match how the API authenticates, so start from what the API expects.

| The API expects | Choose |
| :- | :- |
| An API key or token in `Authorization: Bearer <token>`, as most SaaS REST APIs do | **Bearer** |
| HTTP Basic authentication, `Authorization: Basic <base64(user:password)>` | **Basic** |
| A token in the request body or query string instead of a header | **Body parameter** |
| Signature Version 4 signing, on an AWS service API at an `amazonaws.com` endpoint | **AWS SigV4** |
| A Google Cloud access token | **GCP access token (with Service Account Key)** |
| A request to a Google Cloud service behind Identity-Aware Proxy | **GCP IAP (with Service Account Key)** |
| A JWT signed with your private key, exchanged for an access token (DocuSign, for example) | **OAuth 2.0 JWT bearer** |
| Machine-to-machine OAuth with a client ID and secret | **OAuth 2.0 client credentials** |

The two OAuth 2.0 rows differ in what you hold: a private key points to JWT bearer, while a client ID and secret point to client credentials.

With the GCP access token type, the proxy exchanges the service account key for an access token. One caveat applies: if the connector covers Cloud Storage, signed URLs and downloads of large Go modules can fail.

GitHub repositories are the exception to the table. Give Claude Tag access to them through the Claude GitHub App rather than through any of these credential types.